While a Claude API spend limit increase request is pending, its `resolution` field holds `null`. Code that reads the data should allow for `null` in four more places: the date-time string `resolved_at`, plus `resolved_by`, `spend_limit` and `spend_summary`. These five fields, each declared with "or null" as in the example below, belong to the `IncreaseRequestApproveResponse` object.

```
resolved_at: string or null
```